For an interior-design app, a developer has sketched a scheme that scrambles each homeowner's account number into a fresh token on every Claude API call, hoping Anthropic can use the tokens to tell homeowners apart.

Claude Platform already has a mechanism for this: user profiles, which attribute requests to a particular end customer. The procedure has two steps:

1. Create one profile per homeowner, once, with `POST /v1/user_profiles`. The response contains the profile and an ID that starts with `uprof_`.
2. Send that same ID on every request made for that homeowner.

No scrambling is needed. Anthropic assigns the ID, which is opaque and holds none of the details supplied at creation, such as a name or metadata. A homeowner who returns months later to redo the kitchen still has the profile created the first time, so the app reuses the `uprof_` ID it received then.